**Q: Which MCP servers run on the remote machine in a Claude Desktop SSH session?**

Three kinds of MCP server run on the SSH host in a Claude Desktop SSH remote session:

- A server in a plugin that Claude Desktop copies to the host, as long as the plugin isn't in the `org-plugins` directory.
- A server that a user added as a local server under **Settings > Developer**.
- A server in Claude Code's own configuration on the host, such as the SSH user's `~/.claude.json` or a project's `.mcp.json`.

Managed MCP servers and servers in `org-plugins` plugins are the exception. Those run on the device or are reached from it.